The `build-zoom-rest-api-app` skill in the partner-built Zoom plugin for Claude links five reference documents for the Zoom REST API. Meetings covers CRUD (create, read, update, delete) operations, types and settings. Users covers provisioning and management, and Recordings covers cloud recording access and download. AI Services holds the Scribe endpoint inventory. GraphQL Queries describes an alternative query API, which the skill marks as beta.